**Prompting adaptive thinking to trigger less often**

Adaptive thinking, on by default for Claude Sonnet 5 in the Claude API, has triggering behavior that prompts can steer. Large or complex system prompts can lead the model to emit thinking blocks more frequently than desired. Guidance like this counteracts it:

```text
Thinking adds latency and should only be used when it will meaningfully improve answer quality, typically for problems that require multistep reasoning. When in doubt, respond directly.
```

Measure how any such prompt change affects performance.